# Troubleshooting Claude Code: a fetched page seems incomplete or out of date

WebFetch is the Claude Code tool that Claude uses to look something up on a web page. For most pages, Claude never sees the full text. It asks a question about the page and receives an answer, so its reply can omit anything the question didn't touch. Begin by pressing `Ctrl+O` in the terminal, which displays the question Claude asked and the answer that came back.

**Claude reports that the page doesn't cover a topic, but you know it does.** Ask for another fetch of the same page and name the thing to look for. When you want the unprocessed page instead of an answer about it, have Claude run `curl` on the URL through the Bash tool.

**The end of a long page is missing, or Claude says part of it went unread.** The limit depends on who makes the fetch. The built-in `web-fetch` subagent, which reads pages on Claude's behalf, takes in pages of up to about 48,000 characters in full. When Claude calls WebFetch directly, the tool reads the first 100,000 characters. Ask Claude to fetch the next part of the page, which needs Claude Code v2.1.290 or later.

**The description matches an older version of the page.** WebFetch keeps its copy of a page and reuses it for 15 minutes, so an edit published within that window may not show up in Claude's reply. Set `CLAUDE_CODE_WEBFETCH_CACHE_TTL_MS` to change how long the copy is reused.